Requests for repairs reach Kofi, a facilities coordinator at a school, as loose chat messages that each describe the problem differently. He would like a small shared tool where colleagues enter requests in a consistent shape and his team sorts them.

In Ando, a plugin on the Claude marketplace offering team messaging for people and AI agents, the skill for this is `ando-build-mini-app`. It builds or refines an Ando miniapp for a team workflow, and the listing names triage, structured input, and a shared interactive view as examples. Kofi's consistent request entry is structured input, and the sorting is triage. The skill is used to design the miniapp, validate it, and publish it to the intended audience, which for Kofi is his colleagues. Because it also refines miniapps, he can return to it to change one later.